The `data-ref` link is how S&P Global's earnings-preview-beta report template ties claims to evidence. Every factual claim in the report body, whether a number or a qualitative statement, must be wrapped like this:

```html
<a href="#ref-N" class="data-ref">CLAIM TEXT</a>
```

The `ref-N` ID has to match a row in the Appendix table. The rule covers narrative text, bullet points, table cells and blockquotes, but chart axis labels and tooltips are exempt. IDs are assigned in order (`ref-1`, `ref-2`, ...) as the report is written, and multiple references to one underlying claim share a single ID.